Trial starts jumped at the design-tool company where Noor handles product marketing. Her boss wants to know whether a recent campaign caused it and whether it will last.

Those questions are taken up in the Trend Analysis part of the review written by the metrics-review skill, which belongs to the Product Management plugin in Anthropic's anthropics/knowledge-work-plugins repository. For each metric worth discussing, the skill has Claude cover three things. The first is what happened and how significant the change is. The second is why it likely happened, with attribution based on known events, correlated metrics and segment analysis. The third is whether the change is a one-time event or a sustained trend.

The explanation is a likely cause, and it draws partly on known events. Noor should mention the campaign when Claude asks, during data gathering, about events that might explain changes.